**My loop exited on idle, but a workflow run never ended**

*I break out of my Managed Agents event loop when the session goes idle. After I sent an interrupt, the loop quit and the job was half finished. I thought open runs blocked idle?*

Only running ones do. In Claude Managed Agents (beta), a dynamic workflow run (a multi-thread job started by the agent) keeps the session `running` while it runs, but a paused run does not. A loop that breaks on `session.status_idle` can therefore fire with paused runs still open.

That matches your case: a run paused by your interrupt remains open, and the work isn't done while it is paused. Track each run from `workflow_run.created` to `workflow_run.status_ended`, and don't treat an idle as completion while any tracked run is open.